An insurance-quote aggregator runs its browsing agent on a cluster with tight network rules around every pod. During a test, a page still fetched data from a debugging port inside the browser's own container.

The agent uses the browser toolset, a beta class in the Anthropic Python and TypeScript SDKs through which Claude operates a browser. Rules enforced outside the browser's container, such as a Kubernetes NetworkPolicy or a cloud firewall, do not see loopback (`localhost`, `127.0.0.1`) inside it. With only those rules, a page can reach anything listening there. That includes a DevTools port, which lists the browser's open tabs and the address that controls each one.

The team should count loopback as uncovered by the cluster rules and review what listens there. The toolset's URL policy does not close the gap either, since a clicked link or a redirect can still take the browser to loopback.